**For a lost phone, isn't calling the Claude Enterprise `sign_out` endpoint enough? It ends their sessions, so the thief is locked out.**

That call alone leaves a way back in. The device may still hold a live session with your identity provider, and whoever has the device may also reach the person's mailbox. Either one can be used to sign in to Claude again.

Order matters here. Begin in the identity provider: sign the person out, or disable their account. Only after that should you look the member up by email and call the Admin API's `POST /v1/organizations/users/{user_id}/sign_out` (in beta). The same first step applies when an owner uses the **Sign out everywhere** action in claude.ai organization settings, since that action replaces only the API lookup, sign-out request and retries.